"No lawful transfer mechanism" is the gap recorded when a vendor's Data Processing Agreement says nothing on how international transfers are covered. Claude's assigned work is to look at the particular corridor (where the data originates and where it goes, which regime applies, whether an adequacy decision exists, and any supplementary measures) and establish which mechanism is currently operative, with primary-source citations checked for currency. Anthropic's claude-for-legal repository gives this instruction in the controller-side table of the privacy-legal plugin's `dpa-review` skill.